**How to feed research into `/synthesize-research`**

This guide covers the intake side of synthesize-research, a skill in the product-management plugin of Anthropic's anthropics/knowledge-work-plugins repository that builds structured insights and recommendations out of interviews, surveys and feedback.

**1. Install the plugin and run the command.** Replace `$ARGUMENTS` with your research topic or question.

```
claude plugin marketplace add anthropics/knowledge-work-plugins
claude plugin install product-management@knowledge-work-plugins
```

```
/synthesize-research $ARGUMENTS
```

**2. Supply material in any combination.** You can paste interview notes, transcripts, survey responses or feedback, and you can upload files. Four further channels work only if the tool is connected. A knowledge base offers research documents, interview notes and survey results. A user feedback tool offers support tickets, feature requests and bug reports. Product analytics offers usage data, funnel metrics and behavioral data. Meeting transcription offers interview recordings, meeting summaries and discussion notes.

**3. Prepare four answers.** The skill tells Claude to ask what type of research you have (interviews, surveys, usability tests, analytics, support tickets or sales call notes), how many sources or participants it covers, whether you are investigating a specific question or hypothesis, and what decisions the research will inform.

**4. Know what gets extracted.** For every source, Claude is instructed to pull out six things: key observations, verbatim quotes, behaviors, pain points, positive signals and context. Behaviors are what users actually did as opposed to what they said they do. Pain points include frustrations, workarounds and unmet needs. Context covers user segment, use case and experience level.